Attacker-controlled cell content can execute as a formula in a spreadsheet or as JavaScript in a browser. Claude for Legal answers the first case with its Excel formula-injection defense and the second by HTML-escaping untrusted values in dashboards, treating them as one threat on two execution surfaces. A dashboard that a reviewer opens in a browser therefore counts as a trust boundary, according to the dashboard template in Anthropic's claude-for-legal repository.